In Rust, Ruby, PHP, and Java, using the Anthropic client SDK with Claude in Amazon Bedrock (the `bedrock-mantle` endpoint) means installing two things per language. The first three languages do it from the command line:

```bash
# Rust
cargo add anthropic --features bedrock
cargo add tokio --features macros,rt-multi-thread
# Ruby
bundle add anthropic
bundle add aws-sdk-core
# PHP
composer require anthropic-ai/sdk aws/aws-sdk-php
```

Java declares its pair in a Maven or Gradle build instead. The group ID is `com.anthropic`, the version is 3.27.0, and the artifact IDs are `anthropic-java` and `anthropic-java-bedrock`.